# How Claude Code channels connect outside events to a session

A channel is an MCP (Model Context Protocol) server that pushes events into a running Claude Code session. The events can be webhooks, alerts or chat messages, and they let Claude react to things that happen outside the terminal. Channels are in research preview, and Team and Enterprise organizations must explicitly enable them.

## Where the server runs

The channel server lives on the same machine as Claude Code. Claude Code spawns it as a subprocess, and the two communicate over stdio, meaning standard input and output. The server is the bridge between external systems on one side and the session on the other.

## Two ways that events come in

Chat platforms such as Telegram and Discord are reached by polling. The channel plugin runs locally and asks the platform's API for new messages. When someone sends the bot a direct message, the plugin receives it and forwards it to Claude. This pattern has no URL to expose.

Webhooks from CI or monitoring systems arrive the other way around. The channel server listens on a local HTTP port, the external system sends a POST to that port, and the server pushes the payload to Claude.

## The contract

Whichever way the events come in, a channel server has three duties:

1. It declares the `claude/channel` capability, which makes Claude Code register a notification listener.
2. It emits `notifications/claude/channel` events when something happens.
3. It connects over the stdio transport.

A build failure shows how these fit together. The server has already declared the capability and connected over stdio when the CI system posts the failure to the local port. The server then emits a `notifications/claude/channel` event that carries the failure text into the session.